**Message threads and responses from the fallback model**

A message thread doesn't store a response from the fallback model when a Claude API request uses server-side fallback and enables Resumable Messages (beta header `resumption-2026-10-08`). If the fallback model's response pauses, resume it by sending two things: the resumption token from that response and the full conversation.